**Study Checklist: Named Details in the Zoom Windows Meeting SDK Feature Guides**

Several guides in the zoom-meeting-sdk-windows skill turn on specific names, counts and conditions. The skill covers the Zoom Windows Meeting SDK and is part of the partner-built Zoom plugin in Anthropic's knowledge-work-plugins GitHub repository. Each item below pairs something to recall with the skill's answer.

- **The identifier for screen share capture.** To obtain raw data from a shared screen, the skill says to subscribe to `RAW_DATA_TYPE_SHARE`. It also says the application has to handle dynamic resolution.
- **The two approaches to video capture.** The Raw Video Capture guide sets Recording against Streaming.
- **The permissions for video capture.** That same guide addresses requirements tied to the host and to OAuth tokens.
- **The audio format.** Audio PCM capture is also part of the Raw Video Capture guide.
- **The number of breakout room roles.** There are 5, named Creator, Admin, Data, Assistant and Attendee.
- **The breakout room operations.** The Breakout Rooms guide explains how to create, configure, manage, join and leave rooms.
- **The parts of live transcription.** The Captions & Transcription guide covers automatic speech-to-text, translation across multiple languages, and manual closed captions.
- **The captioning feature tied to a role.** Manual closed captions are a host feature.

For problems in two of these areas, the skill points to its Common Issues document, `troubleshooting/common-issues.md`. It is the listed reference when no frames are received during capture and when breakout room error codes need to be looked up.